**Command to create the self-hosted Agent Proxy key Secret**

This command places the key for Claude Code's self-hosted Agent Proxy into a new Kubernetes Secret that contains the key alone. Run it in your own terminal, replacing the context, namespace, and Secret name placeholders:

```bash
read -rs KEY && [ -n "$KEY" ] && printf '%s' "$KEY" | kubectl --context '<context>' -n '<namespace>' create secret generic '<secret>' --from-file=agent-proxy-key=/dev/stdin; unset KEY
```

It reads the key without echo, continues only if the input isn't empty, pipes the value to `kubectl` over standard input as the file `agent-proxy-key`, and then unsets the shell variable.